# Why the `/sandbox` command in Claude Code can fail to save a change

Bash sandboxing in Claude Code runs Claude's shell commands inside a sandbox that restricts the locations they can write to and the websites or servers they can contact. The `/sandbox` command lets a user change the settings for this feature, but the change does not always get saved. Three error messages cover different situations: `Sandbox settings can't be changed here`, `Sandboxing needs WSL2`, and `Sandbox settings not changed`.

The first message concerns keys that were set somewhere else. If managed settings or the `--settings` flag set any of `sandbox.enabled`, `sandbox.autoAllowBashIfSandboxed`, or `sandbox.allowUnsandboxedCommands`, `/sandbox` halts and prints `Sandbox settings can't be changed here`.

The second message concerns the platform. `Sandboxing needs WSL2` is resolved by moving the Linux distribution from WSL1 to WSL2. That takes two commands in PowerShell, the first to look up the distribution's name and the second to convert it:

```powershell
wsl -l -v
wsl --set-version <distribution> 2
```

The placeholder `<distribution>` stands for the name that the first command reports.

The third message concerns the write itself. Changes made in `/sandbox` are stored in `.claude/settings.local.json`. When Claude Code is unable to save the change to that file, it reports `Sandbox settings not changed`, and the message includes a reason for the failure.

The first and third messages are worded alike but point to different things. "Can't be changed here" means that managed settings or the `--settings` flag set one of the three keys, whereas "not changed" means that saving to `.claude/settings.local.json` failed.